`bubble-letter-generator` is a component of the Bubble Letter Generator plugin for Claude. Its marketplace description says to use it when someone wants a name, a list of names, a few words or the alphabet in "bubble letters, balloon letters, puffy letters or graffiti letters". The description gives a door sign, name tags, coat hooks and place cards as example uses, and the list as displayed ends in an ellipsis after those four.